Telling the customer is the first thing a platform does when it plans to shift that customer's Claude API requests from its zero data retention (ZDR) workspace to its workspace with 30-day retention by its own choice. The routing change waits until the notice has been given. That sequence, notification and then the move, is how a platform stops offering ZDR to an end customer who applied to Anthropic for it.